**Q: I'm an Admin in our Claude Console organization. Is that enough to claim our Team plan's monthly API credits?**

Not by itself. Claiming the monthly Claude Platform API credits takes a qualifying role in two places:

- **On the Claude plan:** for Team, you must be a Primary Owner or Owner. For Max or Ultra, you must be the subscriber.
- **In the Console organization being linked:** you must hold the Owner, Admin, or Billing role.

Your Admin role covers the Console requirement. If you aren't also a Primary Owner or Owner of the Team plan, the claim has to come from someone who is, and that person needs one of the three Console roles too.